**Hardening a flaky browser executor**

*My executor for Claude's browser use tool works in demos but feels brittle. Any established practices I should adopt?*

Borrow them from the computer use tool, whose guidance also applies to executors, the code that carries out `browser_toolset_20260801` calls. Its implementation best practices cover action delays, action validation and logging. Its advice on optimizing model performance with prompting and on managing screenshot history is relevant too. Reusing that guidance doesn't mean switching tools: keep browser use while the work stays inside webpages, and choose the computer use tool itself when the task leaves the browser and Claude needs control of a full desktop.